A regulatory affairs specialist has been burned before by draft study plans that looked finished but were missing a part on stopping treatment. She wants to know whether an AI-written draft gets checked for gaps before she sees it.

In the clinical-trial-protocol skill, a Claude Code skill in Anthropic's anthropics/healthcare GitHub repository, the Step 3 subskill handles this. Its file, `03-protocol-intervention.md` (Clinical Protocol Intervention Details), gives Claude a checklist to run before finalizing. Section 6, Study Intervention, must have been generated with all required subsections, 6.1-6.6. Section 7, on discontinuing the intervention and participant discontinuation or withdrawal, must include all three subsections, 7.1-7.3; subsection 7.3 covers participants lost to follow-up.

She can compare the draft against those same numbers. The skill's README states that its protocols are preliminary and do not constitute FDA or IRB determination or approval.